**`.claude/agents`**

The `.claude/agents` directory holds the agent markdown files that define custom subagents in Claude Code. Adding a file there creates a subagent, and the file can be written by hand or created by Claude on request. If `.claude/agents` didn't exist when the session started, restart Claude Code to load the new subagent. The `/agents` wizard was removed in Claude Code v2.1.198.